Verifying the Jira & Confluence connector in Claude Tag takes one request. The connector links Claude to an Atlassian Cloud site so that it can read and search Confluence pages and read, comment on, and update Jira issues. To check it, go to a channel where the connector is on, open a new thread, and ask Claude to fetch a single Jira issue or Confluence page. You can identify the item by its key or by its URL.